Two locations are valid for the required file in a custom Agent Skill upload on Claude Platform: the upload's root, or the top of exactly one enclosing folder. Supporting scripts and resources travel along in the same directory. The required file is `SKILL.md`. If you archive the directory by its name, the result follows the enclosing-folder layout, as this command does:

```bash
zip -r financial_skill.zip financial_skill/
```